`allowManagedPermissionRulesOnly` is a Claude Code managed setting with a side effect in Cowork (local mode) in Claude Desktop. In a Cowork task that asks before edits, Claude can't write to the folders that a member connects until the administrator adds allow rules for those folders. Like other Claude Code managed settings, it affects Cowork when it is on the computer itself, in `managed-settings.json` or a device management policy, and the Claude Desktop policy doesn't set `requireCoworkFullVmSandbox` to `true`.